Sometimes a single Claude Managed Agents session needs a different system prompt or model than its agent defines. Session creation supports this with overrides that apply to that one session alone. Five settings can be overridden this way: `model`, `system`, `tools`, `mcp_servers` and `skills`. The request still names a pre-created agent through `id`, and it may include or omit `version`. To do this, pass the `agent` parameter as an object of type `agent_with_overrides`:

```
agent: {type: "agent_with_overrides", id, version?, ...}
```